The platform team at an online furniture store wants a nightly job that makes Claude's Slack setup match a file in version control. Before writing it, they need to know what there is to sync and whether code can reach all of it.

The unit to sync is the Claude Tag Bundle, managed through the Claude Tag API (beta, available only to Claude Enterprise organizations). A Bundle's contents are five things: its instructions, repositories, plugins, credentials, and domain entries.

Code can't change those contents for every Bundle, since some are editable only in claude.ai. The on-call Bundle answers changes with `400` and `bundle_on_call`. One with an unsupported attachment returns `400` with `bundle_attachment_not_supported`, except for deleting credentials. Bundles that Claude Tag manages for itself return `404`. The job should report these cases to someone who can change a Bundle in claude.ai and have that person make the edit.